Marta, a freelance web designer, picks one Claude model in Claude Code and then sees a notice naming a different one. She wonders whether she mistyped something. When a model is not available to a user's account, Claude Code can switch to a fallback, meaning a substitute model, and say so:

```
Switched to <fallback> because <model> is not available
```

The notice names both the model now in use and the one her account could not use.

Her client's engineer, who runs Claude Code against a provider deployment, sees a related message:

```
The model ... is not available on your <provider> deployment
```

This one concerns the deployment at the named provider. The fix is stated in the message itself, so the engineer should read the full text that Claude Code prints and follow it.